A crowdfunding site has a Ruby web app and a Python job that drafts campaign blurbs, and both call the Claude API. Its one backend developer wants both to log the same word when a call is rejected, so that a single log search finds every failure of one kind.

Both SDKs read the API's error type string, a name such as `"invalid_request_error"` or `"overloaded_error"`, from a `.type` property on the caught error. The TypeScript and PHP SDKs use `.type` as well.

```python
except anthropic.APIStatusError as e:
    print(e.type)
```

```ruby
rescue Anthropic::Errors::APIStatusError => e
  puts e.type
```

Ruby's classes live under `Anthropic::Errors`, so the full namespace is required. Two SDKs spell the accessor differently: Java calls the method `.errorType()` and Go calls `.Type()`. If the site adds a service in either language, that line needs translating.